**Newbie question: does my MCP tool send back the HTML in its result when Claude calls it? I can't figure out how the UI gets onto the screen.**

The HTML is served separately from the tool result. With MCP Apps (interactive UI that an MCP server renders inside a Claude conversation), the HTML is the content of a resource with a `ui://` URI, such as `ui://quickstart/dice`. When a host that supports MCP Apps calls your tool, it does three things:

1. It reads the tool's `_meta.ui.resourceUri` field.
2. It fetches the resource that the field points to.
3. It renders that HTML in a sandboxed frame.

The host then pushes the tool result to the UI so the page can draw it. Hosts that don't render UI read the text `content` of the result instead.